Participants should be able to tell that a session is being recorded, and the Zoom plugin's cloud recording guide for the Zoom Video SDK for Web (in anthropics/knowledge-work-plugins) recommends a visible indicator for that reason. Its React example shows one to hosts and non-hosts alike, reading "Recording" while active and "Recording Paused" while paused. Two booleans derived from the status decide when it renders in the `RecordingControls` component:

```typescript
const isRecording = status === RecordingStatus.Recording;
const isPaused = status === RecordingStatus.Paused;
```

The indicator's condition is `(isRecording || isPaused)`, with no `isHost` check.